**I updated my agent yesterday, yet this morning's scheduled run used the old version. Don't deployments always follow the newest one?**

They don't. A scheduled deployment in Claude Managed Agents (the beta feature, header `managed-agents-2026-04-01`, that creates sessions on a cron schedule) keeps its agent version even when the agent changes. Editing the agent alone leaves your schedule on the earlier version.

To move forward, update the deployment and pass the same agent ID in the `agent` field. Although the ID is unchanged, that update is what switches the deployment to the agent's latest version. You can check which version a trigger used by reading its deployment run record, which has an `agent` object such as:

```json
{ "type": "agent", "id": "agent_01ghi789", "version": 3 }
```